Add RBAC Group Member is the beta Claude API endpoint that adds a User to an RBAC Group. Its method and path are as follows, with `{rbac_group_id}` identifying the group that receives the User:

```
POST /v1/organizations/rbac_groups/{rbac_group_id}/members
```

One restriction applies. When a group was provisioned by an identity provider, which means that its source type is `"scim"`, its membership cannot be modified via the API, so this endpoint cannot add a User to it.